The ThunderPhone connector, which gives Claude access to a workspace on the ThunderPhone voice AI platform, includes four tools named for calling campaigns: `create_campaign`, `add_campaign_contacts`, `campaign_action` and `get_campaign_stats`. They belong to the connector's support for running outbound campaigns with AI phone agents, and ThunderPhone requires consent from the people who are called.